**Q: Does Block's internal agent work have anything to do with products for its customers?**

Yes. At the time of Anthropic's case study, Block was focused on internal productivity but was also developing customer-facing AI products. Some agentic products already existed in its ecosystem, and Block was prioritizing quality before wider deployment. The company treated internal use of codename goose, its open source AI agent powered by Claude in Databricks, as a testing ground for the infrastructure and design principles behind its next customer offerings. Bradley Axen, Block's Principal Data and Machine Learning Engineer, said, "The big opportunity is having an LLM translate someone's intent into actions on our systems," and he expected that to change both customer products and internal work.